A customer's existing tables and workflows can be brought into Deepline from any of four inputs: a CSV, a shared template, screenshots, or column settings pasted in. Drafting Deepline Plays and spotting missing logic both happen before anything is run. This migration is the job of clay-to-deepline, a skill included in the Deepline plugin in the Claude marketplace.